Sam, a data analyst on a Max plan, once built a Claude Cowork project from a folder on his computer. One day the original local entry is missing from his projects list. His friend on a Team plan has similar projects and saw no change.

Claude Desktop moves projects created from a folder on the computer into the user's Claude account automatically, and each project keeps its name. After the move, the original local project no longer appears in the projects list, so Sam should look for the project under the same name. His folders and files stay on his computer.

On Pro, Max, and Ultra plans, the move happens in Claude Desktop. On Team and Enterprise plans, it happens once Chat and Cowork unified, which combines chat and Cowork, is on for the user. That condition can explain why his friend saw nothing change.